**Questions and answers about the CoinMarketCap plugin for Claude**

*Who powers the plugin?*
The Claude marketplace listing says that CoinMarketCap MCP, its name for the plugin's tools, is powered by CoinMarketCap. In the listing's words, CoinMarketCap is "the world's most-referenced cryptocurrency data platform."

*How do its on-chain metrics differ from its derivatives data?*
The two are presented as separate categories. On-chain metrics are something to explore, and they include transaction fees, whale tracking and address distribution. Derivatives data is something to monitor, with liquidation volumes, funding rates and open interest given as examples.

*Which tools are named for deep analysis?*
There are three: `btc_deep_analysis`, `altcoin_deep_analysis` and `majors_deep_analysis`.

*Are any tools named for price move attribution?*
Yes, two of them. They are `btc_price_move_attribution` and `altcoin_price_move_attribution`.

*Does the plugin list a market overview tool or a contract analysis tool?*
It lists both, as `daily_market_overview` and `perp_contract_analysis`.

*Which tools mention skills?*
The CoinMarketCap plugin's tool list opens with `execute_skill` and `find_skill`, and these are the two tools whose names refer to a skill.

*Where does a user get the plugin?*
The CoinMarketCap page in the Claude marketplace offers an "Add to Claude" link.